**`managed_organization_setup_completed` (Compliance API)**

`managed_organization_setup_completed` is an activity type returned by the Compliance API endpoint GET `/v1/compliance/activities` as a `ManagedOrganizationSetupCompleted` object. It records that setup of a managed organization was completed, where managed refers to an AWS Marketplace organization. The object has a required `actor`, optional `type`, `id` and `created_at` fields, and optional, nullable `organization_id` and `organization_uuid` fields.